**Keeping parallel calls from sharing each other's context**

Sven's research assistant app fires several MCP (Model Context Protocol) calls at one server simultaneously. To keep the code short, he stores the latest context string from the server in one variable per connection and attaches it to everything that goes out next.

The MCP 2026-07-28 specification forbids this. In Multi Round-Trip Requests, a server that needs more input returns an `InputRequiredResult` with `inputRequests` (the requests the client must fulfil), `requestState` (an opaque string to echo back), or both. These two fields affect only the client's retry of the original request. They MUST NOT be used for any other request the client may be sending in parallel.

Sven replaces the shared variable with storage per pending request. If one `tools/call` is waiting on user input while a `resources/read` goes out, the read carries nothing from that tool call's result.